Newly made responsible for Claude in his company's Slack, Ravi has been asked to stop it from calling a retired internal mirror. He has been posting reminders in channels asking people not to send Claude there.

Claude Tag lets him block the domain, which stops requests that a channel's sandbox sends to it through Agent Proxy. He needs the **Owner** role or the **Claude Tag Admin** permission. The steps are:

1. In **Organization settings > Claude Tag**, open the bundle's page from the **Bundles** tab under **Claude's access**.
2. Under **What's in it**, click **Add** and choose **Domain**.
3. Select **Block** and fill in the fields.
4. Click **Block domain**.

The entry then appears under **What's in it** with a **Blocked** badge. In an Anthropic-hosted environment, the block doesn't apply to pages Claude opens with its fetch tool.